Step 7 of send mode in the `cease-desist` skill (ip-legal plugin, Anthropic's claude-for-legal repository) is called the "loud gate." It is a warning and confirmation block headed "BEFORE THIS DRAFT GOES ANYWHERE". The skill tells Claude to display it verbatim before presenting a cease-and-desist draft in chat or writing the .docx file. The user must engage with it, and the skill says that "a blank acknowledgment is worse than no gate." Without explicit engagement, Claude is told not to write the .docx or mark the draft as ready.